Suspending a schedule, resuming it, ending it permanently and firing one session on demand are the four actions available on a cron-scheduled deployment in Claude Managed Agents (beta). Over raw HTTP each is a `POST` to `/v1/deployments/{deployment_id}` plus a suffix: `/pause`, `/unpause`, `/archive` or `/run`, in that order. A raw request must carry the beta header, as this curl call to suspend a schedule does. The SDK methods carry the same names as the suffixes: `client.beta.deployments.pause(id)`, `.unpause(id)`, `.archive(id)` and `.run(id)`.

```bash
curl -fsSL -X POST "https://api.anthropic.com/v1/deployments/$DEPLOYMENT_ID/pause" \
  -H "x-api-key: $ANTHROPIC_API_KEY" \
  -H "anthropic-version: 2026-10-21" \
  -H "anthropic-beta: managed-agents-2026-04-01"
```